**Comparison: three changes that can break a Zoom Contact Center iOS integration**

Three of the iOS problems described in the contact-center skill of the Zoom plugin for Claude, a partner-built plugin in anthropics/knowledge-work-plugins on GitHub, involve something that changes: the app's state, the active channel, or the signature of a callback. The table sets the plugin's stated causes and fixes side by side.

| What changes | Problem | Cause | Fix |
|---|---|---|---|
| The app moves between background and foreground | The session breaks | App lifecycle callbacks are not forwarded to the SDK | Wire app delegate lifecycle methods to `ZoomCCInterface` |
| The channel or campaign context | Duplicate or stale channel sessions | The previous service instance stays active during channel switches | End the current engagement and rebuild the service item |
| The error callback signature | Signature drift | Only the deprecated callback signature is implemented | Implement `onService:error:detail:description:` and keep compatibility wrappers as needed |

The fixes ask for different kinds of work. For background and foreground transitions, the job is a connection: the app delegate's lifecycle methods have to reach `ZoomCCInterface`, because without that forwarding the session breaks.

Channel switching calls for teardown and reconstruction at runtime. The plugin's instruction applies each time the channel or campaign context changes, and it has two parts, ending the engagement in progress and rebuilding the service item.

Signature drift, where an app has implemented the deprecated form of the error callback and nothing else, is resolved by adding `onService:error:detail:description:`. The plugin's advice is to retain compatibility wrappers where they are needed.